# Migration memo: using /ship after leaving GitHub

Teams that learned Claude Code's `/ship` on GitHub will find some habits change on GitLab, Bitbucket, or Azure DevOps. `/ship` opens and reviews a pull request, then runs a watch, where Claude keeps responding to feedback and failing checks. GitHub needs Claude Code v2.1.333 or later, and the other hosts need v2.1.348 or later.

**Permission rules behave differently.** Suppose your settings have an ask rule on `git push`, or a managed hook runs on shell commands. In a terminal on GitHub, `/ship` commits and pushes anyway. On the other three hosts, those two steps become yours.

**The sandbox asks for more.** With the Claude Code sandbox on, an HTTPS remote was the GitHub requirement in a terminal. After the move you need auto mode as well as the HTTPS remote, and a domain list locked by an admin can block the push.

**Reviewer lists need checking.** Besides your own comments, Claude works on comments from these people:

| Host | Commenters |
| :- | :- |
| GitHub | People with write access, and Claude's bot on github.com |
| GitLab | Developer role or higher |
| Bitbucket | Default reviewers, plus people who can push on Data Center |
| Azure DevOps | Required reviewers named individually in a branch policy |

**CI coverage is narrower.** GitHub users saw Claude read GitHub Actions logs and re-run failed jobs. On the new hosts, log reading is limited to GitLab CI/CD, Bitbucket Pipelines, and Azure Pipelines. Re-runs are possible for some GitLab jobs and Azure builds.